Judge re-calibration is one of three upkeep tasks in a living suite, an eval for Claude models, prompts or configurations that is maintained after it is built. The judge is the grader that scores outputs, and it can drift over time. Re-calibration is the response when drift happens. The other two tasks concern the cases: converting new production failure modes into eval cases and hardening saturated items. All three apply even when an audit of the eval found nothing wrong.